**`session.status_rescheduled` next to `session.error` and `session.status_running`**

`session.status_rescheduled` follows a retryable error in Claude Managed Agents. It says that the session is scheduling or rescheduling and is ready to be picked up by the orchestration system. `session.error` is the event that reports an error occurring during processing. `session.status_running` describes the working state: the session has started running and the agent is actively doing work. All three belong to the `session.*` namespace of received events.